"Additional resources" is a page of the Claude Platform documentation, located at https://platform.claude.com/docs/en/about-claude/additional-resources. It gathers two groups of links. The first group, learning resources, holds Quickstarts, Courses, the Claude Cookbook, the use case guides and the Glossary. The second group covers documentation formats optimized for AI ingestion, meaning formats for an AI model to read: the API primer for Claude ingestion and llms.txt.